**Q: Reviewing a teammate's pull request: their Okta federation rule for the Claude API has no `subject_prefix`. Is that a real problem or a nitpick?**

A: It is a real security gap. Every service app under one Okta authorization server shares the same issuer, so the issuer alone cannot tell your app from anyone else's. In Workload Identity Federation, a federation rule that omits `subject_prefix` matches every service app on that server. Any team able to register a service app there could obtain a federated Anthropic token.

Ask your teammate to narrow the rule's `match` block. Okta puts the app's Client ID in the token's `sub` claim for `client_credentials` requests, so setting `subject_prefix` to that full Client ID, with no trailing `*`, restricts the rule to the intended app.